Checking whether a declined request follows Claude Platform's category-based billing rules starts with the model ID. One Haiku model is covered, `claude-haiku-5-5`, along with two Sonnet models, `claude-sonnet-5-5` and `claude-sonnet-5-6`. Opus contributes `claude-opus-5`, `claude-opus-5-5` and `claude-opus-5-6`. Fable contributes `claude-fable-5`, `claude-fable-5-1` and `claude-fable-5-2`, and Mythos contributes `claude-mythos-5`, `claude-mythos-5-1` and `claude-mythos-5-2`. These are the models listed for refusals and fallback pricing, which sets when a refusal is billed and what retrying on another model costs.